`claude_code_personal_environments_disabled` is a `type` value for settings updates in the Claude Compliance API. `GET /v1/compliance/activities` returns it inside the `updates` array of a `ClaudeOrganizationSettingsUpdated` activity. The entry records a change to the Claude Code setting that stops an organization's members from creating personal Anthropic-hosted environments. It has two optional value fields, `current_value` and `previous_value`, each of which is a boolean or null.